A mobile app's own HTTPS redirect URI, one that opens the app, can receive the callback in Sign in with Claude (beta). The callback is the redirect from `auth.claude.com` that carries a single-use code after the user approves. The same URI may open in a browser instead of the app. For that case, the server at the URI must discard the code and redirect to an error page.